**The `data` directory on an added MCP tunnel host: owners and modes**

`data` holds the TLS files and the connect token on a Docker Compose host added to a Claude Enterprise MCP tunnel. Create it from the deployment directory with mode `0700`:

```bash
sudo install -d -m 0700 -o 65532 -g 65532 data
```

Inside it, `data/tls.crt` and `data/tls.key` take owner `65532` and mode `0600`. `data/connect-token` takes mode `0400` with owner and group `65532`. Any transfer copy of the TLS files must be deleted.